Kenji, a game developer, has Claude Code hand a slow build to a helper agent that works in the background. A few minutes in, he sees that the build command itself was moved to the background, although he never asked for that.

Claude Code 2.1.318 made this the behavior of background subagents. A background subagent moves a shell command to the background after 3 minutes, and it does so on all providers. The reason is the prompt cache: moving the command keeps the cache from expiring while the command runs. Kenji's build takes longer than 3 minutes, so it crossed the limit, and the move he noticed is the intended result of the change.